**Q: I'm new to this. If Zoom Video SDK recordings go to my own S3 bucket, does Zoom still hold anything, and who looks after what?**

Zoom keeps the metadata. A cloud recording made with Zoom Video SDK BYOS (Bring Your Own Storage) has two components. The metadata is held at Zoom and is managed through Zoom APIs or the Zoom web portal. The recording files sit in your Amazon S3 bucket and are managed by you or AWS.

For working with the recordings programmatically, use the Video SDK Cloud Recording APIs, which manage, play and download BYOS recordings.